Dolores teaches fourth grade in Ohio and has one free week in the spring. She wants to visit her sister in another state, and she wants to know what the trip would cost right now, with seats and rooms that can still be had.

The Expedia plugin, listed in the Claude marketplace, fits this question. It is meant for planning travel inside Claude, and it searches both flights and hotels with real-time prices and availability. Dolores adds it through the "Add to Claude" link on its marketplace listing and then plans the trip within Claude.

One condition applies: the plugin is currently available for travelers in the US. Dolores qualifies. A traveler outside the US does not fall within that current availability.